**Which desktop actions does the example VNC driver in the Computer Toolset Quickstart cover, and what does the SDK handle for it?**

The example driver in anthropics/claude-quickstarts implements ten tools of `computer_toolset_20260801`: `screenshot`, `left_click`, `right_click`, `double_click`, `triple_click`, `mouse_move`, `scroll`, `type`, `key` and `wait`. It leaves out the other seven: `zoom`, `left_click_drag`, `left_mouse_down`, `left_mouse_up`, `middle_click`, `hold_key` and `cursor_position`. The Anthropic SDK supplies the surrounding pieces, namely the tool schemas, the tool runner, and the refusal of any tool the driver doesn't implement. A call to `zoom`, for instance, comes back refused with `is_error`.